**Q: I assumed any Claude Managed Agents environment could mount my repo and files. My deployment uses a self-hosted environment and got paused with `self_hosted_resources_unsupported_error`. What's wrong?**

That assumption doesn't hold for your setup. In the Claude Managed Agents beta, this value of `paused_reason.error.type` means the deployment configures `resources`, but its environment is self-hosted and cannot mount them. The `resources` array lists what gets mounted or attached for each session: entries of type `github_repository`, `file` or `memory_store`.

The deployment object shows the pause this way:

```json
"status": "paused",
"paused_reason": {
  "type": "error",
  "error": { "type": "self_hosted_resources_unsupported_error" }
}
```

The conflict is between two settings, so compare the deployment's `resources` with the environment named in `environment_id`.